Suppose routing code runs on a timetable, asks the support ticketing system for its newest tickets, and routes them with Claude's classifications right when it retrieves them. Here your own code initiates each run, and no webhook event from the ticketing system is what sets it going. This scheduled way of fitting Claude ticket routing into a support workflow is the pull-based approach.